`close_tab`, `list_tabs`, `new_tab`, and `switch_tab` manage tabs in the Claude API's browser use tool (`browser_toolset_20260801`), and their results take one of two opposite shapes:

| Outcome | `content` | `is_error` |
| --- | --- | --- |
| Success | Exactly one `browser_state` block, with no text or image | Not `true` |
| Failure | Ordinary error text, with no `browser_state` block | `true` |

`browser_state` is the structured tab report. On success, the API composes the text Claude receives from the call and that block, so your executor writes no message of its own.